**Q: single-agent-loop-kit as-tool run: which model, when, how many tasks?**

The as-tool example run of the support-desk example in anthropics/single-agent-loop-kit was made on 2026-10-09 with `KIT_MODEL=claude-opus-5`, and it had no harness errors. Its two full variants were the baseline (the system as it started) and v1 (the `diagnostics` subagent called as a tool). Each one ran two reps of every task. The eval had seventeen tasks at the time, t01 to t17, and the run is scored on those seventeen, so each variant has 34 graded rows and 34 traces. The eval has since grown and has nineteen tasks now.